Checking which issues and incidents are open, reading the root-cause analysis attached to them, and browsing projects, dashboards and connected data sources are all things Claude can do for a user of one observability platform. That platform is Sazabi, and the access comes through its connector in the Claude marketplace, which lets Claude work directly with production data.